**I always assumed law was slow to pick up new technology. Does Anthropic's legal guide take that view too?**

It takes the opposite view, at least for one kind of technology. Anthropic's guide "Claude for the legal industry" says the industry has historically been fast to adopt any technology that drives productivity by accelerating repetitive workflows, and it names drafting, research, diligence and matter management as the areas where this has happened. According to the guide, the technology filling that role today is agentic AI, a term it explains as "systems that act on the work, not just answer questions about it."